Crunched, an AI Excel analyst built on Claude, fills out templates, links into input sheets, and builds valuation models, business cases and analyses from scratch. Anthropic's case study gives two examples. A private equity associate who receives a counterpart's model can have Crunched link a "management scenario" into the associate's own leveraged buyout (LBO) model. A consultant can have it build a fully linked market sizing model with granular assumptions, verifiable rationales and clickable links. One management consulting firm used it to build fully linked market sizing models in hours instead of days.